An old school-timetabling program has no API, so a district's developer built an agent that looks at the screen and fills in the forms. It works with Claude Opus 5 on the Claude API, yet Claude Fable 5.2 answers its first request with a 400 error.

The agent relies on computer use and declares the earlier tool version, `computer_20251124`, which Claude Opus 5 accepts with its beta header. Claude Fable 5.2 rejects that tool on every platform but one. Amazon Bedrock is the exception.

Because this agent calls the Claude API, the developer declares `computer_toolset_20260801` in place of `computer_20251124`. The new name alone doesn't finish the job: the agent loop, the code that carries out the model's actions and reports results, also needs updating for the toolset. The same change applies on any other platform apart from Amazon Bedrock.